While tidying a repository, Jonas wants to move a command-checking script out of `scripts/` and into a folder called `tooling/`. A Claude Code subagent relies on the script, and he wonders whether it must live in some special directory.

It doesn't. The validation script for a Claude Code subagent hook can be created anywhere in the project. The one requirement is that its path match the `command` field in the hook configuration. In the `db-reader` example, a subagent that runs database queries, the `PreToolUse` hook that runs before Bash calls reads:

```yaml
hooks:
  PreToolUse:
    - matcher: "Bash"
      hooks:
        - type: command
          command: "./scripts/validate-readonly-query.sh"
```

With that configuration, the file belongs at `./scripts/validate-readonly-query.sh`. If Jonas moves it, he edits `command` to the new location, `./tooling/validate-readonly-query.sh`.